To log every result, the developer of a calendar-booking agent asks the SDK for the tool output on each pass through the loop, whatever kind of message arrived. One day a booking is created from a turn whose output didn't match its schema.

The agent runs on the tool runner, the beta Claude SDK helper for the tool-calling loop. Its Python method `generate_tool_call_response()`, named `generateToolResponse()` in TypeScript, executes the turn's tool calls. It does so even when the turn stopped with `schema_enforcement_failed`, the stop reason that can flag a schema mismatch on models later than Claude 5.5. The method belongs behind a check that the stop reason is `tool_use`:

```python
for message in runner:
    if message.stop_reason != "tool_use":
        continue
    tool_response = runner.generate_tool_call_response()
```

Any tool call that the developer executes in their own code needs the same check first.